**I typed `agent.model` as a plain string when parsing an archived Managed Agents thread. Is that wrong? And what do the tool entries look like?**

For an agent of `"type": "agent"`, `model` is an object. The example response for Archive Session Thread (Claude API, beta) contains:

```json
"model": {
  "id": "claude-opus-5-5",
  "effort": { "type": "low" },
  "inference_geo": "inference_geo",
  "speed": "standard"
},
"tools": [
  {
    "configs": [],
    "default_config": {
      "enabled": true,
      "permission_policy": { "type": "always_ask" }
    },
    "type": "agent_toolset_20260401"
  }
]
```

The model name is in `model.id`, beside `effort`, `inference_geo` and `speed`. An `agent_toolset_20260401` entry has `configs` and a `default_config` holding `enabled` and `permission_policy`. One exception: when the thread's agent is an advisor (`"type": "advisor"`), `model` is a string.